**The export zip file is unencrypted (Claude Desktop on 3P)**

The export zip file that Claude Desktop on third-party (3P) creates when `exportEnabled` and `enabled` under `claudeAiImport` are on isn't encrypted. Sessions, project files, designs, slide decks, memory, scheduled tasks, skills, plugins, and the arguments of local MCP servers are copied as they are, with any passwords or API keys written in them. Administrators should tell users to import only their own exports, to keep the file private, and to delete every copy when they no longer need it.